Split domains setup in a Claude parent organization begins on the **Identity providers** tab. Add each identity provider with a name users will recognize, such as "Okta (US)", and connect its SSO and directory sync. Next, under **Single sign-on** on the new provider's page, choose who can sign in with it and whether it's shown on the sign-in page. Do this before adding it to a domain, so it's set up as intended as soon as users there can use it. Split domains let one domain use several providers, in beta on Enterprise plans and Claude Platform with centralized management enrollment.